**PostgreSQL and Redis in Claude Code cloud sessions**

PostgreSQL and Redis both come pre-installed on the virtual machine (VM) that runs a Claude Code cloud session, but neither one is running by default. Claude runs the VM's commands for you, so you ask it to start the database you need. For PostgreSQL, Claude runs:

```bash
service postgresql start
```

For Redis, Claude runs:

```bash
service redis-server start
```